Claude, according to the page for Anthropic's webinar "How Anthropic secures its agents," writes most of the code that Anthropic merges in its own engineering. The page describes Anthropic's engineering as a place "where Claude writes most of the code we merge." The webinar, scheduled for January 20, 2027, was to show how Anthropic applies its agent security assumption there as well as in its products.